A VPC limit on the project's AWS account is why the riv2025-long-horizon-coding-agent-demo, an archived re:Invent 2025 coding agent, avoids letting CDK create a fresh VPC. That creation is exactly what happens when a deploy omits the existing VPC's ID. Its CLAUDE.md gives two ways to prevent it: use `make deploy-infra`, which fills in the value itself, or always supply the ID by hand, as in `-c vpcId=vpc-04be60df8488bb6e5` for that account's VPC.